A university department on a seat-based Enterprise plan decides seat upgrades once a term in a budget meeting. Meanwhile, staff who run out of Claude usage keep sending requests for more, and the Admins' daily email fills with items that nobody intends to approve mid-term.

An organization owner can switch those submissions off. Normally, members of seat-based Enterprise plans who reach their included limit see a "Request usage credits" link that asks Admins for a Premium seat or for credits to continue working. To prevent members from submitting such requests, the owner finds the Usage credit requests setting at the bottom of the settings page and toggles it off. Members can then no longer file requests for usage credits.